To hand Claude a prompt built from visual exploration, a user can move controls, look at the result, and then copy the generated text back into Claude. The layout that supports this puts the controls on one side, the live preview opposite them, and the prompt output and its copy button at the bottom, all inside one self-contained HTML file. Anthropic's `playground` skill, in the claude-plugins-official repository, calls such a file a playground.